Someone at a solar installation quoting company logs in by hand each week and pastes a short-lived token into the build server, so that a job can archive unused service accounts. Those Admin API endpoints reject API keys and require an `org:admin` OAuth token.

Workload identity federation replaces the manual step, and automated workloads such as CI should use it rather than an interactive login. The setup is a federation rule with `oauth_scope: org:admin` that targets a service account whose `organization_role` is `admin`. A human must create this one rule in the Claude Console.

The job then sets `ANTHROPIC_FEDERATION_RULE_ID`, `ANTHROPIC_ORGANIZATION_ID` and `ANTHROPIC_IDENTITY_TOKEN_FILE` (or `ANTHROPIC_IDENTITY_TOKEN`), and constructs the SDK client with no arguments. The SDK or `ant` CLI exchanges the token automatically and refreshes it before expiry. By default a JWT with a `jti` claim is accepted once, so each new process and refresh needs a fresh one.